Passing an MCP server to Claude Code on the command line doesn't get it around an organization's filters. A server supplied with `--mcp-config` is still checked against the allowlist and the denylist, unless it is an in-process `type: "sdk"` entry, and both lists stay in force when `--strict-mcp-config` is set. The two settings that do this filtering of configured servers are `allowedMcpServers` and `deniedMcpServers`. Note that certain servers are exempt from the allowlist check.